A missing floor layout costs a plant's morning report only its floor schematic: a single line reports that no layout is on file and explains how to set one up, while everything else stays the same. Missing OEE thresholds, the values that the schematic's colours follow, are replaced by defaults that are labelled as such. Both fallbacks are defined in `daily-production-report`, a skill in the Claude for Manufacturing plugin from Anthropic.